Marcus, a third-year associate, is asked during setup to describe his case theory. He types half a thought, stops to check his notes, and worries that the interview will tidy up his fragment and carry on without him.

The `cold-start-interview` skill in the litigation-legal plugin, part of the GitHub repository anthropics/claude-for-legal, addresses this directly. When a question needs more than a quick tap, the skill tells Claude to ask it and say explicitly: "This one needs a typed answer — I'll wait." Claude is not to move to the next question until the user responds. According to the skill, this matters most in the theory section of the firm-associate path, the branch of the interview for associates and paralegals who produce work product at a firm. There, Claude is told not to paraphrase a half-answer and push on.